A real-estate assistant keeps a note for each property listing, and a weekly cleanup script removes notes for sold homes. The developer worries about removing a note that someone rewrote after the script reviewed it, and planned to reuse the guard object from the edit code.

Each note is a memory, a text document inside a memory store in Claude Managed Agents (beta). DeleteMemory removes one by its `mem_...` ID:

```
DELETE /v1/memory_stores/{memory_store_id}/memories/{memory_id}
anthropic-beta: agent-memory-2026-07-22
```

The object from the edit code is `precondition`, shaped `{"type": "content_sha256", "content_sha256": ...}`, and only update accepts it. Delete has its own optional parameter, `expected_content_sha256`. The cleanup script should pass the SHA-256 hash of the content it reviewed in that parameter. Because the parameter is optional, a delete can also be sent without it.